**Seats & credits**, a step in the Claude for Government organization setup wizard, is a status display rather than a form. Seats are allocated outside the wizard, and Anthropic adds credits to the billing account that the organization draws from, so the owner does not enter either one here. Each line on the step is a check from the Readiness page, and it names who that check is waiting on.